An on-call engineer sees that a proxy in front of the Anthropic API served its own 404 pages for twenty minutes overnight. She fears that the cleanup job in her Kubernetes namespace read those as ended sessions and removed live agent pods.

`cma-dispatcher`, which gives each session in a CMA environment its own sandbox pod, is strict about this. At every sweep interval it asks the API about the session behind each claim it manages, a claim being the object that holds a session's sandbox. Only two answers make it delete the claim along with its running pod: `terminated`, or 404 `not_found_error` with the message `Session not found: <id>`.

Every other answer keeps the claim. That covers a rejected key, an outage, and any other 404, including a proxy's page or the API's reply to an organization without the beta. Her proxy's pages deleted nothing.